**`BetaGoogleManagedProjectStorageControl`**

`BetaGoogleManagedProjectStorageControl` represents the customer-owned storage control in the Claude API's beta Data Controls API for Google-managed projects. It takes a disabled or an enabled form:

```
BetaGoogleManagedProjectStorageControl = BetaGoogleManagedProjectStorageDisabled or BetaGoogleManagedProjectStorageEnabled
```

The control is the customer's Cloud Storage bucket that is set for each region. Its scope is the project's requests that name no user profile, plus requests naming a user profile that has no bucket of its own for the project.